**`static_headers` authentication for Claude custom connectors**

`static_headers` is the authentication type for request header authentication in Claude custom connectors. It serves remote MCP servers that authenticate with a fixed credential, such as a fixed API key or token, rather than with OAuth. The person who adds the custom connector enters the credential once, and Claude sends the API key or bearer token in a request header on every call. It is available on Free, Pro, Max, Ultra, Team, and Enterprise plans.